**Annotated listing: what six lines of Swift do and leave out**

This listing uses Claude for Foundation Models, the beta Swift package for iOS 27, macOS 27, visionOS 27 and watchOS 27 (all in beta). `FindRestaurantsTool` is the app's own type that conforms to `Tool`.

```swift
let model = ClaudeLanguageModel(name: .sonnet5, auth: .apiKey("YOUR_API_KEY"))
let session = LanguageModelSession(model: model, tools: [FindRestaurantsTool()])
let stream = session.streamResponse(to: "Where should we eat tonight?")
for try await partial in stream {
  print(partial.content)
}
```

**Line 1.** `ClaudeLanguageModel` comes from the package. The `.apiKey` mode is for development only, because anyone can extract the key from a shipped app; switch to App Attest or a proxy before release.

**Line 2.** `LanguageModelSession` and the `Tool` protocol are Apple's, as are `@Generable` and `Transcript`. Look them up at https://developer.apple.com/documentation/foundationmodels. The Messages API beneath the package is covered elsewhere, in the Claude API reference.

**Lines 3 to 6.** Each element of the stream is a cumulative snapshot of the response so far.

**What is absent.** No line mentions prompt caching, yet the app has it, since the package applies caching automatically. No line could adjust it either. The cache TTL (its time to live) and the placement of cache breakpoints (the points that mark what is cached) are not configurable.

**Why.** The package surfaces only those Messages API capabilities that Apple's Foundation Models provider protocol is able to express. Caching controls have no representation in that protocol, and a feature without one is not available through the package.